A progress note, lab report or ECG printout in a trial must be recorded at the time of the event, be the first recording of the information, and be accurate, complete and legible. It has to be signed and dated by whoever performed or recorded the procedure, and carry the subject ID so it traces to the participant. Medical records, imaging reports and device interrogation reports are held to the same requirements. Anthropic's clinical-trial-protocol skill (`anthropics/life-sciences`) calls such original records of clinical findings, observations or activities source documents.